At a university astronomy department, the IT group issues its own certificates for internal machines, including the one that serves telescope booking tools. A graduate student wiring an agent to those tools is about to add the host to the permitted list and wonders whether anything has to happen before that.

One step does. The booking service is a Model Context Protocol (MCP) server, which gives agents tools, and its certificate was signed by the organization's own certificate authority. For self-hosted Claude Managed Agents, the student saves the authority's certificate as `ca.pem` and gives it to the server first. On Kubernetes, it goes in the ConfigMap named by `server.trustedCA.configMapName`. On Docker Compose, it goes in the file named by `SSL_CERT_FILE`.

Only after that does the student add the host to `mcp.allowed_hostnames` and apply that change.